**Locked-down build box, no pip installs, no API key. Can I still run the preserved-thinking migration scripts for the Claude API?**

Mostly, yes. The preserved-thinking migration workflow (`/claude-api preserved-thinking-migration`) helps a harness keep earlier `thinking` blocks valid on models such as Claude Fable 5.2. It includes two Python 3 scripts with no dependencies, `prefix_diff.py` and `drop_block_probe.py`, which are extracted under `shared/preserved-thinking-migration/`. Credentials are needed only for the live modes of `drop_block_probe.py`, and neither script prints them. That folder path is relative to the skill's base directory, so prefix it when you invoke a script. Keep your working directory at your own project's directory, because relative paths to your captured requests resolve from there.